**I thought Claude's thinking was off the books for a task budget and only the visible answer counted. True?**

No, thinking tokens are included. A task budget (beta, Claude Messages API, set as `task_budget` in `output_config`) is an advisory allowance for the full agentic loop, and it counts thinking, tool calls, tool results and output.

This affects adaptive thinking, the mode in which Claude determines when and how much to think. On a supported model such as Claude Opus 5.6, adaptive thinking scales down as the budget depletes. When you size the budget, count thinking too: `usage.output_tokens` covers text, thinking and tool calls, so summing it across the loop's requests captures that spend.